**Planning time for a 100-question RAG evaluation**

Roughly 10 minutes was the scale of a recorded 100-question evaluation in which Claude 3 Haiku wrote the answers and Claude 3.5 Sonnet graded them. The average pace was around 6 to 7.5 seconds for each question, and a progress line appeared after every tenth one:

```
Processed 20/100 questions. Current Accuracy: 0.9000
```

Those figures belong to the end-to-end evaluation with re-ranking in the July 2, 2024 Claude Cookbook guide "Retrieval augmented generation". Anyone conserving tokens can consider skipping the full run, and rate limits may apply depending on usage tier.